The `running <-> idle` part of the Claude Managed Agents session lifecycle is the only step drawn with a two-way arrow:

```
rescheduling -> running <-> idle -> terminated
```

`running` means the agent is actively doing work. `idle` means it has finished the current task and is awaiting input. Receiving a new event takes the agent from `idle` to `running`, and once the work is done it returns to `idle`, so a session alternates between these two statuses.